# Design note: containing mistakes in a Messages API computer use deployment

**Risk.** With computer use, Claude operates a desktop from screenshots and acts on whatever the screen shows. Text inside a web page or an image can override our instructions or lead Claude into errors. The design limits how much harm one wrong action can do.

**Boundary.** Claude never connects to the desktop through the API. It returns tool calls, and our program executes them and reports the results. That program and the API key live outside the desktop's environment.

**Control 1: isolation.** The desktop runs in a dedicated container or virtual machine that holds only what the task needs.

- Every session receives its own container.
- No credentials are stored in it, and no host directories are mounted into it.
- Network access is restricted to the hosts the task uses.

**Control 2: approval.** We use the computer toolset, a beta class in the Python SDK (version 1.12.0 or later) and the TypeScript SDK. As of October 2026 it is available on the Claude API and on Claude Models on Google Cloud (Google managed). When creating the instance we pass a function called `confirm`, which the SDK calls ahead of every action. A return value of `True` lets the action run. Any other value refuses it, and Claude is told that a person turned it down.

**Why a person is involved.** The `confirm` function receives the action and its input, but it cannot see the screen. An operator watching the desktop can see what sits at the point Claude wants to click. Screenshots are therefore approved automatically, while every click and every `type` action goes to the operator.